Sam cloned the same repository into two folders to try competing designs, and opened Claude Code in each. He expected the second session to start fast on the work that the first had already paid to process, but it built everything from scratch.

Claude Code's prompt cache matches on the prefix, the start of each request, and the match is exact. That prefix contains details specific to where the session runs. The system prompt embeds the auto memory paths, and the conversation opens with an announcement of the working directory, platform, shell, and OS version.

As a result the cache is effectively scoped to one machine and one directory. Two sessions in different directories build different prefixes and miss each other's cache, even when the code is identical. If Sam wants his parallel sessions to read each other's cache, he should run them in the same directory.